**Q: With Sketch hooked up to Claude, placeholder content can only be swapped for made-up data, correct?**

That's too narrow. According to the Sketch listing on the Claude marketplace, Sketch's MCP server supports two options for filling in a design with Claude: "Replace placeholders with lifelike data, or even pull from real data sets". The first option swaps placeholders for lifelike data, meaning content that looks realistic. The second draws on real data sets instead. The MCP server is the part of the Sketch Mac app that Claude connects to, and it runs locally on your device with any open document. It is started by pressing **S** in Sketch, typing "MCP" and selecting "Start MCP Server".